# Design note: when a Claude Code skill loses its bare command

A bare command is a skill invocation without a prefix, such as `/verify`. Several Claude Code rules make the bare form conditional on what else is loaded, which matters for teams that write these commands into runbooks or scripts.

**Added directories yield to existing skills.** The `--add-dir` flag brings in a directory from outside the project, along with its `.claude/skills/`. On v2.1.309 or later, a skill there receives a prefix when its directory name matches an enterprise, personal or project skill, or a skill from a previously added directory. The prefix is the folder name, so `../cli/.claude/skills/verify/SKILL.md` loaded with `--add-dir ../cli` is `/cli:verify` in that case.

**Order matters between added directories.** With `--add-dir ../a/cli --add-dir ../b/cli`, a `verify` skill in both and none elsewhere, the first keeps `/verify`. The folder name `cli` can't tell the two apart, so the second prefix starts one level up, at the parent folder: `/b/cli:verify`. This behavior also requires v2.1.309 or later.

**Synced skills hold their name conditionally.** A skill synced from claude.ai is invoked by the name it has on the account. `deploy` maps to `/deploy` only while that name is otherwise unused.

**Built-in names stay reserved in non-interactive sessions.** Terminal-only built-in commands can't run in those sessions, yet their names, `/login` for instance, remain unavailable as bare plugin skill commands. `help` and `feedback` are the only terminal-only names released there, so a plugin skill called `help` or `feedback` retains its bare command in a non-interactive session.